Which subagents carry the traffic, and which run together? `coupling_map.py` answers from a trace export. To keep a dropped handoff from slipping by, `chain_coverage.py` verifies that each chain of subagents used in production has an eval task. Token use for an upcoming eval run is predicted by `estimate.py` from an already measured run, then shown beside the actual figure. Task completion, latency, model calls, tokens and cost across two eval runs are laid out by `compare.py`. All four scripts sit in `skill/scripts/` of Anthropic's single agent loop kit.